**Has the ticket server seen the agent yet?**

After a developer stores a credential for a ticket-tracking MCP server in a Claude Managed Agents vault, the server has not been contacted. That is how `wag` credentials (workload authorization grants, in beta) behave at creation. To verify the setup, the developer asks a session for something that only a ticket tool can supply and approves the call if approval is required. Tool output inside an `agent.mcp_tool_result` event is the result to look for. Where the server keeps logs or a dashboard, the entry should appear under the intended agent.